A startup building a grant-writing assistant on Claude Fable 5.2 rewrites a pinned draft at the top of the conversation every turn. The founder proposes letting the API discard the stale reasoning, and expects to save money because discarded material isn't charged.

Half of that holds. With preserved thinking, the Claude API matches each replayed `thinking` block against the `system` prompt, `tools` and earlier messages, and opting in to `drop_block` drops mismatched blocks instead of returning a 400 error. Dropped blocks aren't billed.

Dropping still has a cost. Claude Fable 5.2 re-creates the reasoning it can no longer read, and that can increase output tokens. A pinned document rewritten each turn is a recurring (Tier 3) cause, which keeps costing on every conversation that reaches it. The founder should measure the drops before deciding, not treat them as free.